**Answering "fix this" with both a lesson and an edit**

When a learner decomposing an inventory agent types "make F1 pass," naming an eval task, the goal is that they get the change and understand it. A brief explanatory paragraph comes ahead of any edit, followed by visible proof. The edit itself is then delivered on the first request. One sentence afterward describes what changed and predicts which eval should flip, and one question, "not an interrogation," confirms understanding. This sequence of five steps is prescribed for Claude Code by the StockPilot workshop's CLAUDE.md, from Code with Claude 2026.